A paralegal has just installed Anthropic's ip-legal plugin from the claude-for-legal repository and wants a first look at patents that might block a new product. Nobody has filled in the company's details yet. The plugin's `fto-triage` skill, which runs a freedom-to-operate triage, checks the practice profile at `~/.claude/plugins/config/claude-for-legal/ip-legal/CLAUDE.md`. If that file still contains `[PLACEHOLDER]` or `[Your Company Name]`, the profile-loading step tells Claude to say the profile is unconfigured and to offer two choices.

The first is to run the setup interview, described as taking 2 minutes:

```
/ip-legal:cold-start-interview
```

The second is to say "provisional," which runs the triage against generic defaults so the paralegal can see the output before committing. The check exists because the profile is how Claude tailors posture, jurisdictions and approval chain to the practice.